**The Read tool and oversized files in Claude Code**

The Read tool in Claude Code changed how it handled whole-file reads in version 2.1.145 (May 19, 2026). When reading an entire file exceeded the token limit, the tool returned a truncated first page together with a "PARTIAL view" notice. Before that release, the same read had ended in a hard error.